A paid speed option was passed over while tuning a landscaping firm's quote-letter drafter on the Claude API. The firm's owner never stated how much extra each letter could cost, and a bare "too expensive" would suggest that she had.

The options table of a measured latency search has exact wording for levers (candidate changes) left untested because of scope or resources. The status is "not tried", and the reason is "not asked for", "out of budget", "needs an eval" or "above your cost limit". The last one comes with the price. When the limit is the default and not one the user named, as here, the entry also says that no extra cost was agreed. "Out of budget" is a different reason: the budget for measuring is agreed separately from the cost limit per task.